**Q: I've been reading the Linear example in Anthropic's claude-quickstarts repo. My understanding is that the bridge learns Claude has finished through a webhook, then looks the session up to see where the answer belongs. Is that right?**

That's right. In the Linear × Claude Managed Agents quickstart, a `session.status_idled` event arrives at the bridge's `/managed-agents/webhook` route once Claude has run to idle. The bridge calls `sessions.retrieve`, reads the session's metadata (`linear_session_id` and `linear_org_id`), and posts the reply with `createAgentActivity`. The file responsible is `src/managed-agents-webhook.ts`, which works in three steps: `beta.webhooks.unwrap`, then a filter by metadata, then posting the reply.